On Claude Haiku 5.5, input text counts as roughly 30 percent more tokens than it did on Claude Haiku 4.5. The cause is the newer tokenizer, the part of the model that cuts text into tokens, and every model using that tokenizer shows the same kind of increase. As a rough illustration, a document measured at 10,000 tokens on Claude Haiku 4.5 would land near 13,000 on Claude Haiku 5.5. The actual growth varies with the content, so the percentage is an approximation.